**The four-step cost estimate for an eval hill-climb**

The cost estimate for an eval hill-climb (repeated rounds of changing a Claude-powered app and rerunning its eval) is built from real numbers in four steps:

1. Sum the token usage across all cases.
2. Multiply by per-token prices, which yields the cost of one pass at one rep.
3. Time a real pass end-to-end to get the wall-clock duration.
4. Add a rough allowance for the analysis turns in each round.

The fourth item is typically small relative to the eval itself. The estimate is prepared when the user asks about cost or gives a budget.